Inside an inherited point-of-sale codebase for a florist, a developer adds Claude-written gift card messages. The Anthropic C# SDK sample he pasted calls `.Select` and `.OfType<TextBlock>()` on the reply, and his project does not recognise them.

The SDK's C# samples assume `ImplicitUsings`, a project setting that `dotnet new console` turns on. He can check for this line in the `.csproj`:

```xml
<ImplicitUsings>enable</ImplicitUsings>
```

The florist's project file lacks it, so he must write out whichever `using System...;` lines the code needs, next to the Anthropic imports:

```csharp
using System;
using System.Linq;
using System.Collections.Generic;
using System.Threading.Tasks;
using System.IO;
using Anthropic;
using Anthropic.Models.Messages;
```

A project created with `dotnet new console` has the setting enabled already, and the same Claude API sample code needs no such additions there.